A construction firm has added its project-schedule MCP server as a connector, and the developer wants an end-to-end trial that travels the same path a site manager's request will.

An MCP tunnel in Claude Enterprise is tested with a real tool call from a member of your organization. The member finds the connector in their connector settings in claude.ai and clicks **Connect** to sign in. Next, the member asks Claude to use one of the connector's tools, such as a schedule lookup.

Within 2 minutes of the call, the developer reads the log of `mcp-proxy`, the tunnel's proxy, because the command covers only that window. With Docker Compose, from the deployment directory:

```bash
docker compose logs --since 2m mcp-proxy | grep "request completed"
```

For a research preview tunnel in claude.ai, the test applies only on release 3.0.0 or later.